**Overriding the default Mantle endpoint**

By default, Claude Desktop on 3P, the third-party inference setup of Claude Desktop, sends Amazon Bedrock Mantle traffic to `bedrock-mantle.<region>.api.aws/anthropic`. An administrator can replace that endpoint by supplying a complete SDK base URL that keeps the `/anthropic` path, as in `https://bedrock-mantle.us-east-1.api.aws/anthropic`. The place to enter it is the optional **Bedrock base URL** field among the connection fields of the in-app configuration window.